Late in a debugging session, Rafael has captured the credential that Claude sent to his deployment service and wants to see what it says. He pipes it through `base64 -d` and gets an error.

The credential is Claude Tag's identity token for Federated agent access, a JWT whose claims sit in its middle segment. JWT payloads are base64url-encoded, which is why a plain `base64 -d` often fails. With the token in `$TOKEN`, this Python one-liner picks the middle segment, restores the padding and prints the JSON:

```bash
python3 -c 'import base64,json,sys; p=sys.argv[1].split(".")[1]; print(json.dumps(json.loads(base64.urlsafe_b64decode(p + "=" * (-len(p) % 4))), indent=2))' "$TOKEN"
```

Rafael can then compare `iss`, `aud`, `exp` and `sub` with his configuration. Decoding doesn't verify anything, so his gateway still has to check signature, issuer, audience, expiry and subject. If he adds the subject he finds to an access rule, he should first confirm that it starts with his **Subject prefix**.